**Q: Human at a laptop versus automated job: do both obtain an `org:admin` token for a Claude Console organization the same way? I figured CI would just run `ant auth login` too.**

They take different routes. Signing in with the `ant` CLI and the `org:admin` scope is the path for a person at a terminal, and that person must hold the admin role.

For an automated job running on a platform that has an identity provider, the route is Workload Identity Federation (WIF). An admin creates a federation rule, and that rule grants the `org:admin` scope to the job. The token you get either way is short-lived and acts as a person or a service account. If the job's platform has no identity provider, a Console Admin API key is the credential that fits instead.